**Q: On Amazon Bedrock I can't find the memory directory in my Managed Agents sandbox. Isn't a memory store supposed to show up as a folder?**

Not on Amazon Bedrock. A memory store (beta) keeps an agent's text documents across sessions, and on Bedrock the agent gets to it through memory tools that the service runs. No directory is mounted in the sandbox for it. For the setup steps, follow AWS's documentation.

Check your beta header too, because it also differs. Memory store requests on Bedrock use `managed-agents-2026-04-01`. Do not send `agent-memory-2026-07-22` there; that header is for memory store calls on the other platforms.